**Which Claude Code option decides how my terminal alerts me when a task is done?**

That is `preferredNotifChannel`. It picks the way Claude Code notifies you in two situations: a task has completed, or a permission prompt is waiting. In `/config` it is labeled **Local notifications**.

The value is a string, `"auto"` by default, and you can set it in any settings file, whether user, project, local, or managed. For example:

```json
{
  "preferredNotifChannel": "terminal_bell"
}
```

That value rings the bell character in any terminal. If you use a mod that sends notifications, those go through the same setting.